**In the Vercel self-hosted sandbox quickstart, the function and the sandbox each install the Anthropic SDK separately. I assume they're set to the same version range so the APIs line up?**

That's right. In this quickstart from anthropics/claude-quickstarts, the Vercel Function `api/webhook.ts` uses `@anthropic-ai/sdk ^1.0.0`, and the `npm install` that runs inside each Vercel Sandbox uses the same `@anthropic-ai/sdk ^1.0.0`. The point is that the worker API inside the sandbox matches the one the function was built against. The code that depends on it in the sandbox is `runner/runner.mjs`, which runs the TypeScript SDK's `EnvironmentWorker.handleItem()` on the work item the function has already claimed.